Office Hours, in a Claude Enterprise rollout, are drop-in sessions held weekly or biweekly. Users bring real work and get hands-on help from champions, the enthusiastic early adopters who help drive adoption across their teams. Office Hours are one element of the structured training program recommended for Claude Enterprise, and they are especially valuable in the first 30–60 days.